**When I update `metadata` on an agent, does it overwrite everything like `tools` does? And how would I drop a single key?**

The two fields behave differently in Claude Managed Agents (beta). An array field such as `tools` is fully replaced by what you send, while `metadata` is merged key by key. A key in your request is added if it's new or updated if it exists, and keys you don't mention stay as they are. To delete a key, send it with a value of `null`, which is `None` in Python:

```python
agent = client.beta.agents.update(
    agent.id,
    metadata={"team": None},
)
```

After this Python call, `team` is gone and every other metadata key on the agent is unchanged.